**Q: I stream Claude's reply in Java, but afterwards I also want a normal `Message` object. Must I stitch the events together by hand?**

The Anthropic Java SDK has a helper for this: `com.anthropic.helpers.MessageAccumulator`. It records events while you process them and builds a `Message` similar to the one the non-streaming API would have returned. Three calls are involved: `MessageAccumulator.create()` makes one, `accumulate(event)` feeds it an event, and `message()` gives the result once the stream has been consumed.

```java
MessageAccumulator messageAccumulator = MessageAccumulator.create();

try (StreamResponse<RawMessageStreamEvent> streamResponse = client.messages().createStreaming(params)) {
    streamResponse.stream().forEach(event -> messageAccumulator.accumulate(event));
}

Message message = messageAccumulator.message();
```

Here `client` is an `AnthropicClient` and `params` is a `MessageCreateParams`. The accumulator works with asynchronous streams too.